**Hiding the 1M context choice from gateway-served Claude Desktop**

An administrator who serves Claude Desktop from the Claude apps gateway and no longer wants its model picker to offer a 1M context window has up to two edits to make in `gateway.yaml`. If the `models` list includes a hand-added entry with an `id` ending in `[1m]`, such as `corp-sonnet[1m]`, that entry has to be deleted, since the gateway would still serve it. The other edit also reaches matched developers' terminal sessions. It goes in the policy's `cli` key, inside `env`, and sets the variable `CLAUDE_CODE_DISABLE_1M_CONTEXT`:

```yaml
cli:
  env:
    CLAUDE_CODE_DISABLE_1M_CONTEXT: "1"
```